Before letting her team use generated code to connect a university library's catalogue to another service, technical lead Amara has one question: what is the code based on? She wants it to follow what the other service's documentation actually says.

Versori addresses this point in the Claude marketplace listing for Versori Skills, its plugin for building data integrations with the Versori platform and the versori-run SDK. The plugin takes what Versori calls "a research-first approach that grounds code generation in gathered API documentation." An API is the interface through which one program talks to another, and its documentation describes how to use it.

Research-first refers to the order of work: API documentation is gathered, and the generated code, which takes the form of type-safe TypeScript workflows, is grounded in it. That description is Versori's own claim about its plugin, which is how Amara should present it to her team.